Sending a different API version on one request is allowed in the Anthropic TypeScript SDK, at a price: types might be incorrect, and the SDK might behave in other unexpected or undefined ways. By default, the version sent is the one that goes with the major version of the SDK. It travels in the `anthropic-version` header, which a per-request option can replace:

```typescript
// params holds max_tokens, messages and model
await client.messages.create(params, {
  headers: { "anthropic-version": "My-Custom-Value" }
});
```